**Claude Opus 5 on the Claude API: do I add a zero for the minor version, following the `claude-opus-4-8` pattern?**

Leave it off. The model ID for Claude Opus 5 is `claude-opus-5`, and Claude Sonnet 5 is `claude-sonnet-5`. Major-version releases drop the minor segment from the ID altogether.

This follows from the format that Claude model IDs have used since the 4.6 generation:

```text
claude-{name}-{major}[-{minor}]
```

The bracketed `-{minor}` is optional. A release with a minor number includes it, as Claude Opus 4.8 does in `claude-opus-4-8`, while a major release such as Claude Sonnet 5 or Claude Opus 5 ends right after the major number. Any code of yours that parses or builds these IDs should allow for both shapes.